"Consent required" is a label on several Claude Desktop on 3P (third-party) keys, among them `inferenceVertexCredentialsFile`, `inferenceAnthropicGoogleCloudProjectId`, `inferenceAnthropicGoogleCloudWorkspaceId`, `inferenceFoundryResource`, `inferenceFoundryBaseUrl`, `inferenceFoundryTenantId` and `inferenceFoundryClientId`. For these keys, a value delivered by a bootstrap server applies only after the user approves it, unless machine-scoped device management set that server's address. The `trustBootstrapDelivery` key overrides that default. No approval is needed for a value set in an MDM profile, the local configuration file or the Enterprise Admin Console.